The community manager at a design agency notices that Claude now appears in the company's open #announcements room on Slack. She asks IT how it got there.

IT can check the Compliance API activity feed for `ccr_slack_channel_joined`. This activity records that Claude's Slack app joined a public Slack channel at an organization administrator's request.

```
GET /v1/compliance/activities?activity_types[]=ccr_slack_channel_joined
```

Each activity carries `slack_channel_id`, the channel that the app joined, with values like "C01ABC...", along with `slack_team_id`. IT compares `slack_channel_id` with the ID of #announcements and reads `actor` and the optional `created_at` on the matching entry. The activity describes public channels joined at an administrator's request, so a match tells the community manager that an organization administrator asked for the join. IT should page through results until `has_more` is `false`.